**Giving a tool result's payload a usable type in a widget**

A TypeScript MCP App widget that wants to read fields such as `items`, `createdAt` or `seq` from its tool result starts out with values typed as `unknown`. The fix is to declare a type that mirrors what the server sends and cast the payload to it. The cast is needed because `@modelcontextprotocol/ext-apps` declares the payload of the `toolresult` event, `params.structuredContent`, as `Record<string, unknown>`. Inside the event listener, where `params` is the event argument:

```ts
type CartResult = { items?: string[]; createdAt?: number; seq?: number };
const sc = params.structuredContent as CartResult | undefined;
```